**`org:admin` does not belong on the operator's rule**

`org:admin` is a scope that covers the whole Admin API. Don't add it to the federation rule of an operator service account, the account that bills customers in Claude Platform's Linked billing beta. The federation rule, which lets your back end call the Claude API as that account, comes with the default scope `workspace:developer`. Keep that default: your back end needs it to create user profiles, to check whether customers are linked, and to unlink them.